A food truck operator hoped to buy a second vehicle before the summer season and wanted to understand which borrowing options were tied to the accounting software he already used.

The `lending` skill in the "[Retiring] Intuit QuickBooks" plugin, found in the Claude marketplace, covers QuickBooks Capital small-business financing. Four offerings fall within it: the QuickBooks Term Loan, the Line of Credit, the Intuit Business Credit Card (issued by WebBank) and the QuickBooks Business Loan Marketplace.

Loan details are among the things users can still get through this connector until it retires. It leaves the directory on Dec 22, 2026 and stops working in January 2027; to keep using QuickBooks in Claude, he would connect Intuit QuickBooks, move his automations and skills over, and disconnect the old connector.